After a small refactor, the live commentary panel of a Ruby chess-coaching app went blank. Token counts were still being recorded correctly, yet students saw no analysis. The only change was that the line recording usage had moved to the top of the method.

Order matters for streams in the Anthropic Ruby SDK. `stream.accumulated_message` waits for the end of the stream, which consumes it, and once a stream is consumed `stream.text` yields nothing. So `stream.text`, the helper that hands over text as it arrives from the Claude API, must be called first:

```ruby
stream = client.messages.stream(
  model: :"claude-opus-5-6",
  max_tokens: 64000,
  messages: [{ role: "user", content: "Comment on 1. e4 c5 2. Nf3" }]
)

stream.text.each { |text| print(text) }   # first
message = stream.accumulated_message      # second
puts message.usage.output_tokens
```

With the lines in this order, students get the live commentary and the app still gets its final usage figure.